`history`, your own copy of the conversation when you manage a message thread (beta, Messages API) by hand, is updated only after a request succeeds. It is the record that gets resent when the server's short-lived copy can't be continued. Three steps follow a successful reply: add the messages you sent, add Claude's reply as an assistant message, and save the reply's `id` for the next continue request. A reply with `stop_reason == "refusal"` is not recorded. In Python:

```python
history.extend(new_messages)
history.append({"role": "assistant", "content": reply.content})
previous_id = reply.id
```